**Q: I ran the formatter in anthropic-sdk-ruby and my diff exploded with files I never opened. What should I have done, and which style problems actually fail CI?**

Format only the files you touched, as the repository's CLAUDE.md advises:

```sh
bundle exec rubocop -a <files>
```

CI doesn't check formatting, so a whole-tree `./scripts/format` also reflows long lines and restyles files in `rbi/` (Sorbet signatures) and `sig/` (RBS signatures) that you never opened. Line length is never what fails CI, because rubocop runs with `Layout/LineLength` excluded. Trailing whitespace and missing parentheses do fail it, and the guide notes that trailing whitespace is easy to pick up while resolving a sync conflict.